**Exercise: which bucket details would pass registration?**

To use Amazon S3 for customer-owned storage in Enterprise Frontier Safeguards (EFS, in beta), you register the bucket with the Admin API. This call in the Anthropic Python SDK is valid:

```python
import anthropic

client = anthropic.Anthropic()

storage = client.beta.organization.external_storage.create(
    display_name="Claude retention",
    provider_config={
        "type": "aws",
        "account_id": "111122223333",
        "bucket_name": "acme-claude-retention",
        "region": "us-east-1",
    },
)
print(storage.id, storage.status.type)
```

The four fields of `provider_config` identify the bucket. Judge each change below.

1. **`bucket_name` becomes `acme.claude.retention`.** Invalid, because dots are not allowed.
2. **`bucket_name` becomes `Acme-Retention`.** Invalid, because only lowercase letters, digits and hyphens are accepted.
3. **`bucket_name` becomes `acme-retention-`.** Invalid, because the first and last characters must each be a letter or digit.
4. **`bucket_name` becomes `ac`.** Invalid, because the length must be 3 to 63 characters.
5. **`bucket_name` matches a bucket that you already own, and the setup file from the Claude Console will create the bucket.** Choose another name. Reuse is ruled out in that case, and the name must also be globally unique.
6. **`account_id` has ten digits.** Invalid, because the field takes the 12-digit ID of the AWS account that owns the bucket.
7. **`type` becomes `s3`.** Invalid, because the value for Amazon S3 is `aws`.
8. **`region` names a different region from the one that holds the bucket.** Activating the bucket fails. The field must give the bucket's actual AWS region, and it must be a region that Anthropic supports.